**Enterprise-grade power and reliability as the requirement**

Enterprise-grade power and reliability were what a retail services company of this scale and reach needed from an AI platform, in the view of Tenex Managing Partner Arman Hezarkhani. He described Claude as "one of the leading models we could stand up quickly at their scale." The company in question was Advantage Solutions, which worked with Tenex, an AI transformation firm, and selected Claude as one of the platforms it would build around.